**Can I get suspended for filing too many content reports to Anthropic?**

What counts is whether the notices are unfounded. Anthropic reserves the right to suspend the processing of notices from users who frequently submit notices that are manifestly unfounded. In that case it is the handling of your notices that gets suspended. There is a separate rule for content: Anthropic reserves the right to suspend users who frequently provide manifestly illegal content. Anthropic provides a warning before suspension, whether the reason is repeated illegal content or repeated baseless notices about Claude content.